To let an MCP server work with files on the Desktop while keeping it out of Documents and Downloads, a user grants access to the Desktop folder and nothing else. The Model Context Protocol (MCP) calls such a granted folder a root. Granting it does not by itself block other paths, because the MCP SDK performs no automatic enforcement. The server's developer has to implement a path check, and only then does the Desktop-only limit actually apply.